Joel Hron, CTO at Thomson Reuters, described his company's approach to AI in Anthropic's case study on its use of Claude. "We combine real expert human knowledge with advanced technology," he said. Hron noted that Thomson Reuters has experts in many different domains who generate content and workflows, and he cast AI as a tool for distributing their expertise through the company's software.